**Which Claude model should I start with for an agentic coding tool?**

*I'm building a coding agent on the Claude API. Should I go straight to the most expensive model?*

Start with Claude Opus 5.6, whose model ID is `claude-opus-5-6`. It is the recommended default for most work on the Claude API, and that recommendation covers complex agentic coding.

Claude Fable 5.2 (`claude-fable-5-2`) sits a step above it. Fable 5.2 is intended for the hardest long-running agentic and research tasks, and its pricing is 2x that of Claude Opus 5.6. If your agent's jobs fall into that hardest, long-running category, Fable 5.2 is the model to move up to. Otherwise, put `claude-opus-5-6` in the `model` field of your Messages API requests.